A whole-application user profile for Enterprise Frontier Safeguards (EFS) on Claude Platform can be created or selected for you, marked as non-promptable. This happens when the Claude Console asks about your end users and you reply **No** with EFS selected. If your application has no approved profile so far, you then wait for Anthropic to approve this one. Its ID is available to copy on the **User profiles** page of the Console.